**Q: A colleague is worried that once we roll out Claude it'll be able to read everything in our systems. What can it really see?**

On Team and Enterprise plans, Claude works with what staff give it. That means text they type or paste, files they upload such as spreadsheets, PDFs and documents, and, if connectors are turned on, content it can read from tools like Google Drive or Microsoft 365.

Anything you haven't connected is out of Claude's reach. Even with connectors enabled, Claude pulls in only what's relevant to the question someone asks. A typical case is a development director uploading last year's gift spreadsheet to ask which lapsed donors to call first, or a program lead pasting survey responses to find themes.